**My user typed something while Claude was busy running tools. Where do I put it?**

On the Claude API, put it in the user message that carries the `tool_result` blocks, as a text block after the last `tool_result`. Add the text before you send that message for the first time. On models with preserved thinking (Claude Opus 5.6, for example), the API runs a prefix check: changing an earlier message can make the thinking after it invalid, and the request can get a 400 error. Editing the tool-result message after it has gone out would be such a change.

One exception applies. If Claude's turn also called a server tool that has no result yet, or used programmatic tool calling, hold the words for the next user message.